An additional $6 million was the price a top-four global bank faced to ingest three kinds of telemetry into a legacy SIEM (security information and event management platform): Amazon VPC Flow Logs, AWS CloudTrail and Microsoft 365 telemetry. That cost kept the data out of reach. The Claude case study on Vega reports that the bank gained this telemetry by using Vega, an agentic cyber defense platform with Claude as a reasoning engine.